**The `zod ^4.2.0` requirement in MCP TypeScript SDK v2**

`zod`, the schema library, must stay at `^4.2.0` or later in a server built on v2 of the Model Context Protocol (MCP) TypeScript SDK, says the SDK v2 guide in Anthropic's mcp-builder skill. Zod 3 is not supported, and schemas from Zod 4.0–4.1 fail to type-check in `registerTool`. Such a server may run anyway, since `tsx` skips type-checking. In that case the SDK logs a fallback warning, and with Zod versions before 4.1.13 it also drops `.describe()` text from the schemas the server advertises.

```json
"zod": "^4.2.0"
```